**Can I get a full list of everything that differs between two requests?**

*Our last deploy touched the prompt builder in several places, yet each response names a single cause.*

Cache diagnostics on the Claude API doesn't return a complete diff. When it compares a request with the one named in `diagnostics.previous_message_id`, `cache_miss_reason` reports only the earliest divergence, and later ones might be hidden behind it.

Work through them in sequence: fix the reported cause, send the requests again, and read the new result. A timestamp in the system prompt could produce `system_changed` while an edited earlier message goes unreported. Once the model, system prompt and tools all match, that edit can surface as `messages_changed`.